# Worked example: fetching and caching one Zoom access token

This walkthrough traces a single token through the Server-to-Server OAuth example with Redis caching that ships in the Zoom plugin, a partner-built Claude plugin in Anthropic's knowledge-work-plugins repository. It assumes the cache is empty, so the `tokenCheck` middleware must obtain a token.

The `getToken` function sends this request, where `qs` is the `query-string` package:

```javascript
const response = await axios.post(
  'https://zoom.us/oauth/token',
  qs.stringify({
    grant_type: 'account_credentials',
    account_id: ZOOM_ACCOUNT_ID
  }),
  {
    headers: {
      'Authorization': `Basic ${Buffer.from(
        `${ZOOM_CLIENT_ID}:${ZOOM_CLIENT_SECRET}`
      ).toString('base64')}`,
      'Content-Type': 'application/x-www-form-urlencoded'
    }
  }
);
```

The form-encoded body carries the grant type and the account ID. The app's credentials travel in the header instead: the client ID and client secret are joined by a colon, base64-encoded and sent under the `Basic` scheme. The response data holds `access_token`, `expires_in` and `scope`.

Next, `setToken` writes the token to Redis:

```javascript
await redis.setex('access_token', expires_in - 10, access_token);
```

Suppose, purely for the arithmetic, that `expires_in` were 600. The key would live for 590 seconds and disappear 10 seconds ahead of the token's real expiry.

Two failure paths exist at this stage. If the result of `getToken()` contains an `error`, `tokenCheck` answers HTTP 401 with a message that starts "Authentication failed". If getting or caching the token throws an exception, it answers HTTP 500 with "Token generation failed".